**Materiality checks in the `/matter-update` skill**

Anthropic's litigation-legal plugin, published in the GitHub repository anthropics/claude-for-legal, helps in-house counsel manage a portfolio of legal matters. Its `/matter-update` skill appends a dated event to a matter's history file and refreshes that matter's row in the log. One field in the row, `materiality`, receives special treatment.

The field holds one of four values: `reserved`, `disclosed`, `monitored` or `none`. For most fields, the skill prompts only when the event is likely to affect them. Four kinds of event, however, force a re-check of materiality: substantive events (new facts, a key document, a merits ruling), strategy events (a posture shift, a settlement offer made or received), risk re-assessments (severity or likelihood changed), and regulatory or enforcement developments. In these cases the skill instructs Claude to always prompt and to keep the user from moving on without an explicit answer. For a substantive event the prompt reads:

> "This event is substantive. Does it push `materiality`? Current: `[current]`. Options: `reserved / disclosed / monitored / none`. Change?"

The user may reply `no change`, but the reply has to be stated, because silence does not count as an answer. The outcome goes into the history entry on two lines:

```markdown
**Materiality check:** [no change / changed from X to Y]
**Reasoning:** [one sentence]
```

The forced prompt does not move the judgment to Claude. Among the things the skill says it does not do is decide whether a new development warrants a reserve or a disclosure. It raises the question of reclassification, and the user supplies the answer.